**Clearer writing from Claude Opus 5.6 starts with an audit of the prompt**

If readers struggle to follow what Claude Opus 5.6 writes, look through the system prompt for instructions to take out. A rule that has the model abandon grammar to save words is a typical example. Anthropic tested the model without rules of that kind and found more natural writing that was easier to read. The remedy is the removal of outdated style rules.